**Could someone give me a checklist of the built-in ways to shrink what goes into Claude on each request?**

Claude Platform has four input-trimming levers, each aimed at a different kind of waste:

- **Dynamic filtering** in the web fetch tool keeps boilerplate out of fetched pages.
- **Image resizing** brings vision inputs to the right size.
- **Tool search with deferred loading** loads a tool definition only when it is needed.
- **Programmatic tool calling** lets Claude run several tool calls from code, so only the filtered result enters the context.

Start with the one that matches what your requests carry, such as web pages, screenshots, large tool catalogs or bulky tool results. The levers interact with the prompt cache and with each other, so check the net effect of each change.